`max_tokens=10` in a Claude Messages API request caps the reply so tightly that a broad prompt gets truncated. This Python SDK example detects the cut:

```python
client = anthropic.Anthropic()
response = client.messages.create(
    model="claude-opus-5-6",
    max_tokens=10,
    messages=[{"role": "user", "content": "Explain quantum physics"}],
)

if response.stop_reason == "max_tokens":
    print("Response was cut off at token limit")
```

Inside that branch, consider making another request to continue the response. Requests that enable the beta Resumable Messages feature use that feature's steps for a `max_tokens` stop instead.